`/background` and the `←` key both move a Claude Code conversation into a background session, which keeps running without a terminal attached. In v2.1.214, a session backgrounded either way and then left idle with nothing running began having its process stopped, the same treatment any other idle session gets. Before that release, such a session kept its own process and the background service running indefinitely.